**I kicked off a long job from my phone on the way in. Now that I'm at my computer, can I bring it into my terminal?**

Yes. A long-running task started in the Claude mobile app, or in Claude Code on the web, can be pulled into your terminal with Teleport. Run this command:

```bash
claude --teleport
```

One condition applies: Teleport requires a claude.ai subscription. The Claude Code terminal CLI also supports Anthropic Console accounts and third-party providers, but this particular feature needs the subscription.